A warehouse supervisor saved the company's internal inventory dashboard for the browser built into Claude Desktop. Since an update, Claude opens the page without a word but asks again before it reads the stock table or acts on the page. His usual "Allow for all tasks" choice for a plugin's tool is also unavailable.

Both effects come from `mcpPersistentAlwaysAllowEnabled`, which his administrator has set to `false`. Claude Desktop v6.28899.2 (2026-11-19) extended that value in two ways. Claude began asking again before it reads or acts on a private-network site saved for the built-in browser, although it can still open that site without asking. The value `false` also turned off "Allow for all tasks" on tools of a plugin's remote MCP server that Claude Code runs.

The supervisor can answer the prompts as they appear. Anything more lasting depends on the administrator's value for this managed key.